Each organization's transparency log, a beta part of Access Transparency, exists so that the event record can be checked for alteration. The log is append-only and signed, and every event recorded after its creation is committed to it. The organization verifies inclusion proofs and consistency proofs on infrastructure that it runs itself, which confirms that its record of human access by Anthropic personnel has not been changed.